**Minutes of a go/no-go call: returning a restored Kubernetes deployment to service**

*Context:* the team restored a database backup of self-hosted Claude Managed Agents on Kubernetes. The server was running without sandboxes, and clients were stopped.

**Item 1: Are the workspace files saved?** Lena noted that idle cleanup was off and asked whether copying could wait. Omar said no: starting the sandboxes permanently removes `/workspace` files for every session created after the backup, whatever the idle cleanup setting. *Decision:* the wanted files were copied first.

**Item 2: Start the sandboxes.** Omar started the workers that he had stopped. From the top directory of the old archive (the archive of the release that the backup came from), he deployed the sandbox chart, which restarts the dispatcher:

```bash
helm upgrade cma kubernetes/chart --namespace cma -f cma-values.yaml --wait
```

The team has three environments, so he ran it three times, each with that environment's Helm release name, namespace, and sandbox values file.

**Item 3: May clients reconnect?** The agreed test was to start a session and ask the agent to run a command. A failure would have kept clients stopped while the team troubleshot the deployment. The command ran. *Decision:* go.

**Action items**

- Omar checks when idle cleanup is safe to turn back on.
- Lena contacts the creators of the scheduled deployments that the team paused and asks them to unpause the ones they still want.
- Because the deployment uses the Files API, Omar runs `cma-server files audit`, following the documentation in the new archive, to list files whose contents are gone.